`autoMode.classifyAllShell`, the Claude Code setting that suspends Bash and PowerShell allow rules while auto mode is active, doesn't change what the classifier looks at in a Code Mode session. There, the auto mode classifier reviews the code that runs the shell commands, and this remains so even when the setting is on:

```json
{
  "autoMode": {
    "classifyAllShell": true
  }
}
```